**`authorization_token` and auto mode in Managed Agents (Python SDK 1.5.0)**

`authorization_token` stopped being needed for mounting public GitHub repositories in Managed Agents sessions with version 1.5.0 of the Anthropic Python SDK, released on 2026-09-10. The change was stated for public repositories. Version 1.5.0 added a second Managed Agents feature as well, auto mode tool permissions.